Sam is an independent consultant who analyzes CITE-seq data for small labs and uses Claude.ai rather than Claude Code. For a new contract he wants Claude equipped with a TotalVI workflow and tuning advice.

He can add the scVI-Tools skill bundle himself. It is a single skill for deep learning-based single-cell analysis with scvi-tools, and it covers TotalVI for CITE-seq. As an individual Claude.ai user, Sam follows these steps:

1. Download the ZIP file for the scvi-tools skill.
2. Open skills in Claude and select Add.
3. Choose the upload option, then select the skill ZIP file.

If skills or Add doesn't appear, he searches Settings for "Code execution" and makes sure it is on. A user on a Team or Enterprise plan contacts the team admin in that case.